How many requests reach a triage channel, and how long did each one wait for a first reply? The messages already in Slack hold those answers, since channel history counts as data. Claude Tag reads that history and turns it into charts, so a channel with no connections at all can still get them. Charts of metrics kept in a data warehouse are different, as they require a warehouse connection.